**Looking for a permission switch in the wrong place**

Lena, a backend developer, has spent an afternoon in the protocol specification. She is hunting for the rule that keeps a note-taking tool on her laptop away from her SSH keys and off the network.

She will not find one. The tool is a local Model Context Protocol (MCP) server, and the access such a server has to her machine is not governed by the protocol. How she runs the server process governs it. Launched normally, it is a child process of her user account: it inherits her environment variables, reads what she can read, and connects outward to anywhere.

To narrow that access, Lena has to change how the process is run. A reduced-privilege boundary is hers to enforce, by running the server in a container, a sandbox or a virtual machine (VM).